An engineering lead writes the planning notes that her migration team will follow. She wants to know how a translator can obey such notes and still introduce a bug.

One documented case is run1-toml, the port of toml 0.10.2's `encoder.py` from Python to TypeScript in Anthropic's code-migration-kit-with-claude-code. Translation A, which followed the rulebook, had a faulty `isTable` function that treated arbitrary class instances as tables. The run's difference report traced the defect to a gap in the migration's inventory. Its rows said "plain-object guard" but then specified the guard as an exclusion list ("not a tz.ts class instance"), which is not a plain-object test. Any class missing from the list was misclassified.

The report called the defect unreachable in decoder-produced data but wrong for user-supplied data, and queued it as Amendment 6. The lead can check that each label in her notes matches its specification.